**Q: Do I need to enumerate every tool name from my MCP server before Claude can use them? There are dozens.**

You don't. With the MCP connector (beta) in the Claude Messages API, a toolset is the `tools` entry that controls which tools of a Model Context Protocol (MCP) server are enabled, and the smallest one names only the server:

```json
{"type": "mcp_toolset", "mcp_server_name": "example-mcp"}
```

That entry enables all tools of the server called `example-mcp` in `mcp_servers`, with default configuration. Tool names matter when you want something narrower. The connector can allowlist specific tools so only those are enabled, denylist the ones you don't want, or apply custom settings to individual tools.